An explicitly chosen effort level could lose to a model's launch-default effort in Claude Code before version 2.1.280. The affected choices were a per-model level, an `effortLevel` set in project, managed or `--settings` settings, and the `/effort` command in the Agent SDK or in headless `-p` runs. Release 2.1.280 ended this precedence for the three models that had it: Opus 4.7, Opus 4.8 and Fable 5.